Reformatting the whole repository after each small change was Samuel's workaround, and it filled his diffs with unrelated edits. He wants only the file that Claude Code just touched to be tidied, but his script does not know which file that was.

His plugin already has a hook, an action that Claude Code runs automatically, set on `PostToolUse` with the matcher `Write|Edit`, so it fires after Claude writes or edits a file. The hook's input includes the edited file's path. The script that the hook runs, `scripts/format.sh`, can read it with `jq` and pass it to Prettier:

```bash
#!/bin/bash
f=$(jq -r '.tool_input.file_path') && npx prettier --write --ignore-unknown "$f"
```

Here `jq` pulls `.tool_input.file_path` out of the hook's input into the variable `f`, and Prettier then formats that one file.